**A teammate mentioned Autofix Bot and I'm pretty new to this stuff. I got the impression it only hunts for security holes. Is that all it does?**

No, security is one of three things it looks for. Autofix Bot, a Claude marketplace plugin made by DeepSource Corp, is a code review agent, and its listing says it detects security vulnerabilities, code quality issues, and hardcoded secrets. So beyond security holes, it flags problems with the quality of the code, and it flags secrets that have been written directly into the code. The short description on the listing begins with the same three categories: "Code review agent detecting vulnerabilities, quality issues, secrets."